**Which fields change when porting a `between_tools` request to `claude-opus-5-6`?**

*Raw JSON, Messages API. Current body:*

```json
{
  "model": "claude-sonnet-5-5",
  "max_tokens": 4096,
  "thinking": { "type": "between_tools" },
  "messages": [{ "role": "user", "content": "..." }]
}
```

Besides the model ID, look at three fields. Remove `thinking` or set its type to `"adaptive"`, because Claude Opus 5.6 returns a 400 error for `between_tools`, the Claude Sonnet 5.5 type that turns off up-front thinking. Where you want less thinking, add a lower effort level, the setting that controls how much the model thinks. Finally, raise `max_tokens`, since thinking tokens count toward it and need room.

```json
{
  "model": "claude-opus-5-6",
  "max_tokens": 16000,
  "output_config": { "effort": "low" },
  "messages": [{ "role": "user", "content": "..." }]
}
```